A startup's technical founder notices that his engineers now ship far more code each week with AI help, and the systems they build have grown more intricate. He wonders whether safety checks are keeping pace. Anthropic gave that same concern as its reason for launching automated security reviews in Claude Code on August 6, 2025. In its words, "As developers increasingly rely on AI to ship faster and build more complex systems, ensuring code security becomes even more critical." The two features it released, the `/security-review` command and a GitHub Actions integration, place security reviews inside the workflows a team already has, and their purpose is to help catch vulnerabilities before they reach production. For the founder, that means adding review to the terminal and pull request steps his engineers already follow.